**Unrecognized or inaccessible model in the Claude Code CLI**

When the model configured for Claude Code is unknown or off limits to your account, the remedy depends on how the CLI is running. An interactive session offers `/model`, which lets you pick from the models your account can use. A non-interactive `-p` run takes a valid alias or ID through `--model` or through `ANTHROPIC_MODEL`, and its hint says `Run --model`. In both modes the message starts with `There's an issue with the selected model (claude-...). It may not exist or you may not have access to it.`